**Since the Claude in Chrome side panel runs in the cloud now, I can quit the desktop app for good, right?**

Only for some tasks. The Claude in Chrome side panel reads the tab you're on with no extra setup, so that much works on its own.

Three kinds of tasks still depend on the Claude Desktop app: those that need your local files, those that need your computer, and those where Claude drives Chrome from another surface instead of from the side panel. For these, Claude Desktop must be open and connected, even though the side panel's Claude Cowork session runs in the cloud.